**`smart_reports_enabled` and `smart_reports_attribution_enabled`**

Smart Reports show how an organization uses Claude, and `smart_reports_enabled` in the Claude Compliance API response of `GET /v1/compliance/organizations/{organization_id}/settings` reports whether they are on. `smart_reports_attribution_enabled` ("Allow attribution to individual org members") reports whether Smart Reports can show which member ran a session. A name can appear in a report even when attribution is false. Attribution can also be true while Smart Reports are off, because it applies to earlier reports too. The attribution entry can be omitted when the API key was not created in the requested organization, and its absence does not mean it is off.